The founder of a small logistics software company has a board meeting coming and needs slides on how the product stands against its rivals. In the same week, her head of sales asks for material that reps can use in contested deals. Both requests fall within the stated uses of the competitive-brief skill in Anthropic's product-management plugin, published in the anthropics/knowledge-work-plugins repository.

The skill is meant for four kinds of work: informing product strategy or feature prioritization, building sales battle cards, preparing board or investor materials, and deciding where to differentiate versus achieve parity with competitors. Her board slides match the third use, and the sales request matches the second. She runs `/competitive-brief` followed by a competitor or feature area, and when Claude asks what decision the brief will inform, she names the one she is working on.